**Do I pick "chat" or "task" before typing in Claude Desktop on 3P?**

*New here. How do I tell the app which kind of conversation I want?*

You don't choose first. When Unified Claude is on in Claude Desktop on third-party platforms (3P), you type straight into the message box on the home screen, and each message you send from there starts a task. A task is a conversation in the **Claude** tab in which Claude has more tools than in a chat. If your device doesn't have Claude's virtual machine, you get tasks without shell commands. Some earlier versions start a chat instead: before 20.3155.0 where the app finds that the virtual machine can't run, and before 20.10192.0 on Windows with the legacy `.exe` install.